**Is there a quick way to check my mic setup without launching the whole ElevenLabs and Claude voice assistant?**

A one-line Python command does it. The ElevenLabs <> Claude cookbook in the anthropics/claude-cookbooks repository offers this test of the microphone setup:

```bash
python -c "import sounddevice as sd; print(sd.query_devices())"
```

It imports `sounddevice`, the package the cookbook's WebSocket streaming script uses for real-time microphone recording, and prints the result of `sd.query_devices()`. The cookbook lists the command in its microphone permissions troubleshooting, right after the permission fixes for macOS, Windows and Linux.